A Console Admin API key that has access to the beta Safety Cases API on Claude Platform is given two scopes automatically. With `read:compliance_review_cases`, it lists and reads Safety Cases and Safety Notices; neither kind of record ever contains a message's prompt or response. With `write:compliance_review_cases`, it responds to a Safety Case. Reading a flagged message is a separate step, and for that the caller obtains an access token.